**Q: All I have so far is an idea for a candle business, with no website yet. I assume the Shopify plugin for Claude is only useful once you already have a store, right?**

That assumption is mistaken. According to its listing in the Claude marketplace, the Shopify plugin lets you turn a small business idea into an ecommerce website using Shopify's AI store builder. The listing gives the steps in this order: you describe what you sell, create your store, add products, and sell online. For your candle idea, the first step would be describing the candles you plan to sell. Connecting an existing Shopify store is a second use of the plugin that the listing describes separately.